Before his team adds anything new to Claude, the operations lead at an architecture studio wants a precise inventory of what it can do. A colleague has suggested a way to reach the studio's meeting records from Claude, and he asks for the full list of operations.

The suggestion is the Circleback connector, a Claude marketplace listing that brings context from Circleback into Claude. It provides nine tools, meaning the named operations it makes available:

- `SearchMeetings`
- `SearchTranscripts`
- `GetTranscriptsForMeetings`
- `ReadMeetings`
- `FindProfiles`
- `FindDomains`
- `SearchCalendarEvents`
- `SearchEmails`
- `SearchSupportArticles`

Four of the names mention meetings or transcripts, which is the material his colleague had in mind. Two begin with "Find", for profiles and domains. The last three begin with "Search" and name calendar events, emails and support articles. He copies all nine Circleback tool names into his review notes.